**144 columns and an `analysis/` directory**

A terminal width of 144 columns or more, the fullscreen layout, and an `analysis/` directory in the workspace are the conditions under which Claude Code's code-modernization plugin opens its live progress pane without being asked. On a narrower terminal the pane is held back. A user who wants it out of the way presses **hide** at its top. The pane is early access and loads only when Claude Code is started with the function-hooks flag `CLAUDE_CODE_ENABLE_FUNCTION_HOOKS=1`.